**Q: We've run Terraform for years and now want Anthropic's provider in the root module, for the Claude API. What goes in the file?**

**A:** Three blocks: the provider requirement, a variable for the organization ID, and the provider configuration.

```hcl
terraform {
  required_providers {
    anthropic = {
      source  = "anthropics/anthropic"
      version = "~> 0.3.0"
    }
  }
}

variable "organization_id" {
  type = string
}

provider "anthropic" {
  organization_id = var.organization_id
}
```

Treat `~> 0.3.0` as a placeholder and swap in the newest minor version that the Terraform Registry lists. The Claude API requires `organization_id`, and the provider block is the only place that sets it, which is why the variable exists. You can fill the variable through `TF_VAR_organization_id`. The provider is in beta, so expect breaking changes, and run it on Terraform 1.11 or later.